**Q: I'm not a lawyer. Will the regulatory-legal `comments` skill in claude-for-legal block me from doing anything until an attorney signs off?**

No, its consequential-action gate covers only two actions: logging a decision as "filing", and producing a comment letter or regulator-response draft for submission. Before either, the skill tells Claude to read the `## Who's using this` section of `~/.claude/plugins/config/claude-for-legal/regulatory-legal/CLAUDE.md`. If the Role there is Non-lawyer, Claude is to ask whether you have reviewed the matter with an attorney, and it is told not to log "filing" or produce a submission-ready draft without an explicit yes.

Tracking views, deadline reminders and "not-filing / waived" decisions do not require the gate.